`(event_id, delta.index)` is the key under which a Claude Managed Agents (beta) client stores live preview text from `event_delta` events. The first half picks the message, and the second picks the content block in that message. An entry comes into being with the first delta for its index, and each later delta adds its `delta.content.text` to the end. In Python, with a plain dictionary named `previews`:

```python
key = (event.event_id, event.delta.index)
previews[key] = previews.get(key, "") + event.delta.content.text
```